**Code with Claude: Anthropic's developer conference**

Code with Claude is the developer conference run by Anthropic, the company behind Claude. The event lasts a full day and is built for two audiences, developers and founders. Its format combines live workshops, demos of the latest capabilities, and 1:1 office hours, in which an attendee meets one on one with the teams behind Claude.

The conference began in a single city. In its announcement of March 18, 2026, Anthropic said that Code with Claude had launched in San Francisco the previous year. The same announcement said that the event would expand to three cities in spring 2026. San Francisco remained on the schedule, and London and Tokyo were to host the conference for the first time.

Anthropic also described a larger program for that year. The 2026 agenda, it said, included an expanded lineup of technical sessions and talks. Speakers were to come from two groups: Anthropic's own engineers, and developers at startups and enterprises shipping with Claude. The full agenda was not part of the March announcement, and Anthropic told readers to check back in early April for a preview of it.

The 2026 edition therefore grew in two respects, according to Anthropic: it added two cities to the original San Francisco location, and it widened the lineup of sessions and talks.